**`registryType: cargo` in the MCP Registry**

`registryType: cargo` marks a package in an MCP Registry `server.json` as a Rust crate that is distributed as source through crates.io. This route is idiomatic for the Rust ecosystem and consistent with the way Rust command-line tools are usually published. It has one cost for users: they need the Rust toolchain (`rustup`) in order to run `cargo install`. The MCP Registry is in preview, and breaking changes or data resets may occur before general availability.

```json
{
  "registryType": "cargo",
  "identifier": "widget-mcp",
  "version": "0.3.0",
  "transport": {
    "type": "stdio"
  }
}
```